**The top row of my timing table is far quicker than everything else, yet the Claude API latency report didn't pick it. Is that a bug?**

Probably not. In a measured latency search, which weighs many changes on an eval, seconds only rank the configurations that are already eligible. A configuration (model, effort and thinking settings) is judged with the combination of changes it carries, and it has three tests to pass:

- It clears the quality bar on the eval.
- It holds any limit set on the second wait, the latency measure tracked beside the chosen one.
- It sits within the cost limit per task.

Both results, the fastest at no more than the baseline's cost and the fastest overall, come from that eligible pool. Check your top row against each test.